A pharmacology researcher is about to commit several months of work on the strength of a recommendation from Claude, and she has only a confident paragraph to go on. The Claude Academy course AI Fluency for Scientists (beta) teaches that the way a question is asked changes how the AI arrives at its answer. Its example: asking for a random number gets the likeliest reply, often 7, while asking Claude to build and run a generator gets a real random draw. When an answer matters, she should ask in a form that lets her validate how Claude got there. For her decision, that means requesting an answer that shows the underlying assumptions, so she can check each one.